A team about to request special access for its Model Context Protocol (MCP) server can sometimes drop that step entirely. The deciding question is whether the server already answers from the internet. When it does, Claude connects to it directly through a connector in the Messages API, Claude Managed Agents or claude.ai. When it can't have a public endpoint, or inbound traffic from Anthropic's IP addresses can't be allowed, the feature to use is an MCP tunnel, in research preview on Claude Platform and available in Claude Enterprise.